# Decision Guide: Acting on Relation Scores from the claude-cookbooks Knowledge Graph Evaluation

In Anthropic's claude-cookbooks knowledge graph evaluation, a relation is an edge between two entities, labeled by a predicate such as "commanded". Precision is the share of extracted edges that match the hand-labeled gold set, and recall is the share of gold edges that were found. The questions below help in deciding what to do with a relation score.

**Is the score in the expected range?** With `claude-haiku-4-5` and the guide's extraction prompt, the recorded relation baseline was 0.70–0.85 precision, 0.55–0.70 recall and 0.60–0.75 F1. The evaluation's README treats these ranges as indicative, because model non-determinism changes scores between runs.

**Is coverage of edges the priority?** Alongside that `claude-haiku-4-5` baseline, the README names relation recall "the hard number": the extractor tends to be conservative and favors fewer high-confidence edges over exhaustive coverage. The extraction prompt can be tuned for recall with an instruction such as "extract every stated relationship, even minor ones". That change has a cost, since it trades precision for recall.

**Is finding the right connections enough?** If so, the existing metric answers the question, because it measures whether the right pairs of entities were linked.

**Do the labels also have to be right?** If so, the reported relation recall should be read as an upper bound. The evaluation ignores predicate wording, so it cannot tell whether an edge was labeled correctly. The README says stricter scoring would mean adding a predicate-similarity check, and its example is one Claude judge call per candidate pair.